Before moving a long-output batch job off Claude Sonnet 4.6, check that the new model can also reach 300k output tokens. Eight other models are listed as able to: Claude Haiku 5.5, Claude Sonnet 5, Claude Sonnet 5.5, and Claude Opus 4.6, 4.7, 4.8, 5 and 5.5. On each of them, as on Sonnet 4.6, the higher ceiling is a beta available through the Message Batches API with the `output-300k-2026-03-24` header.